Loomi Connect is a Claude marketplace plugin that lets Claude work with Bloomreach Marketing and Search accounts. Among the tools on its listing are these seven:

```
calculate_report
estimate_eql_cost
execute_analytics_eql
get_campaign_calendar
get_catalog_usages
get_cloud_organization_details
call_tool
```

Two of them, `estimate_eql_cost` and `execute_analytics_eql`, have `eql` in their names, and three of them begin with the prefix `get_`.